**I heard the OpenAI-compatible route to Claude can't stream, and that only `max_tokens` works for length. True?**

Both claims are wrong. Claude's OpenAI SDK compatibility layer fully supports `stream` and `stream_options`, and it fully supports both `max_tokens` and `max_completion_tokens`. The `stop` field works with any stop sequence that isn't whitespace. What must change is `model`, which has to be a Claude model name. With an OpenAI Python client pointed at `https://api.anthropic.com/v1/`:

```python
stream = client.chat.completions.create(
    model="claude-opus-5-6",
    messages=[{"role": "user", "content": "Write a short poem."}],
    max_completion_tokens=2048,
    stream=True,
)
```

The layer is intended mainly for testing and comparing models, and the native Claude API offers the full feature set.